Before a measured latency search on a Claude API workload sweeps any settings, the user approves a budget for measuring and the decision rules are put in writing. At the end, the report brings these back together with a figure for what was spent, so the approved amount and the spending can be read side by side with the rules. All three appear under one added heading, "the rules written beforehand".